Enabling Claude Cowork for some teams and not others, then changing that as adoption grows, takes two steps on Claude Enterprise. An admin first places users into groups, either by hand or from the identity provider through SCIM (a user-provisioning standard). Each group is then assigned a custom role that sets which Claude capabilities its members may use. Anthropic calls this feature role-based access controls and introduced it on April 9, 2026.